MailerLite appears in the Claude marketplace as a plugin, under the tagline "Turn Claude into your email marketing assistant". Its listing describes connecting Claude with MailerLite as a way to create an email assistant of one's own. According to the listing, that assistant can build email, analyze campaign performance, manage subscribers and more, and the user directs all of it with natural language prompts.